**Q: A friend told me quick questions through the Claude Android widget are separate from my normal allowance. So I can use it freely when I'm close to my cap?**

Your friend is mistaken. Every interaction started through the Claude Android widget counts toward your usage limit. It makes no difference which of the three buttons you press: a conversation opened with the spark-icon chat button, a photo chat opened with the camera button, and a dictated chat opened with the microphone button are all counted. The widget, available on Android 8.0 Oreo and above, gives you one-tap access to Claude from the home screen, but it isn't a way around the limit.